**Is the version header optional for analytics?**

*I'm writing a small HTTP client for the Claude Enterprise Analytics API. It only reads reports, so I assumed I could skip any version header. Can I?*

No. Send the `anthropic-version` header on every request to the Claude Enterprise Analytics API, with its value set to one of the available API versions. The rule covers the whole API: the engagement and adoption endpoints (user activity, summaries, projects, skills, connectors) and the cost and usage endpoints alike. It includes each follow-up request when you page through results. Setting the header once as a default in your HTTP client is a simple way to attach it to every call.